The browser compatibility table in the Zoom plugin's Video SDK web reference (anthropics/knowledge-work-plugins) shows video and audio as supported in all four browsers that it covers. For both features the minimum versions are Chrome 80+, Firefox 75+, Safari 14+ and Edge 80+. The Video row and the Audio row of the table carry identical version numbers.